Access Transparency reaches only part of `api.anthropic.com`. For the Claude API, it covers prompts, completions and data directly embedded in API inputs: when Anthropic personnel view that content, an `anthropic_access` event is written to the Compliance API Activity Feed. The Message Batches API and the Files API are served from the same host yet are not covered. Their exclusion matches zero data retention (ZDR), which does not cover these two APIs either.